**Q: Some Claude API examples pass `content` as plain text and others pass a list of objects. Which one is right?**

Both are valid. In a Claude API input message, `content` can be a single string or an array of content blocks, where each block has a `type`. The string form is shorthand for an array holding one block of type `"text"`. These two messages are equivalent:

```json
{"role": "user", "content": "Hello, Claude"}
```

```json
{"role": "user", "content": [{"type": "text", "text": "Hello, Claude"}]}
```

A plain string is the shorter way to write one piece of text. The array form spells out each block and its type. Either shape works in the `messages` parameter, including on the beta `POST /v1/messages/count_tokens` endpoint.